Whenever Omar changes a Claude Desktop setting for his bank's engineering teams, he posts in chat asking everyone to quit and reopen the app. Some people do, and others carry on with the old configuration until the next day.

The teams get their settings from a Claude apps gateway. By default, an open Claude Desktop waits 24 hours before it shows a restart dialog for a changed policy. Omar can shorten that wait with `relaunchEnforcementHours` in the policy's `desktop` block:

```yaml
managed:
  policies:
    - match: {}
      desktop:
        relaunchEnforcementHours: 0
```

With `0`, the dialog appears as soon as Claude Desktop finds the change, and an open app checks every 10 minutes by default. After the dialog, the app restarts on its own following 2 minutes of inactivity. The key needs Claude Code v2.1.260 or later on the gateway server and Claude Desktop 1.40609.0 or later on members' machines.